**We're porting a no-thinking triage bot from the Messages API to Claude Managed Agents. Can it keep running without thinking there?**

It can't. Thinking is always on in Managed Agents, and turning it off is a capability of the Messages API alone, where it is done through `thinking.type`. Plan the port on the basis that the agent will have thinking enabled. The control that Managed Agents gives you in its place is effort: lower the effort on the agent's model. Lower effort is the setting meant for faster or cheaper responses. If the bot strictly must run with thinking off, it has to stay on the Messages API with a model that allows that, such as Claude Haiku 5.5 with `"disabled"` at `high` effort or lower.